**`async_tools` and its names across SDKs**

`async_tools` turns on async tools, which let the agent keep working during tool calls, for a Claude Managed Agents (beta) session. Its enabling value is `{"type": "enabled"}`, passed in the request that creates the session.

| SDK language | Name |
| --- | --- |
| Java, PHP | `asyncTools` |
| C#, Go | `AsyncTools` |

The choice is fixed once the session exists. It applies to the primary thread, to subagents and to the threads of workflow runs.